**Server tools plus schema-shaped JSON, Python or TypeScript SDK. Which method do I call, and where's the result?**

Call `client.messages.create()`, put your schema in `output_config.format` (the JSON outputs feature of Claude structured outputs), and pull the JSON out of the last `text` block in the response. Skip the parse helpers here. In both languages they read the first `text` block, and when Claude uses a server tool, that position can be occupied by text or JSON written around the tool call.

Look at the stop reason before parsing, since a refusal or the token limit can cut a response short. If the server tool is web search, the request succeeds, but the JSON won't carry citations.